To keep certain sites out of a Claude Managed Agents agent's search results, a Terraform configuration lists their domains, and any result hosted on one of them, or on a subdomain of one, is never returned. Setting this blocklist rules out also setting the allowlist `allowed_domains`, since the two cannot be used together. The Anthropic Terraform provider names the blocklist `tools.agent_toolset_20260401.configs.web_search.blocked_domains`, a List of String in the `anthropic_beta_agent` resource.

```terraform
# excludes example.com and subdomains such as ads.example.com
blocked_domains = ["example.com"]
```